**`label_trigger` and `assignee_trigger` with `track_progress`**

`label_trigger` and `assignee_trigger` are Claude Code Action inputs that matter in v1.0 on `labeled` and `assigned` issue events when `track_progress` and a `prompt` are both set. The label must match `label_trigger`, whose default is `claude`. The assignee must match `assignee_trigger` if one has been set. Setting `label_trigger` to another label makes the action use that label. Filtering labels in the workflow's `if:` calls for an empty value, which accepts any label when a `prompt` is set:

```yaml
label_trigger: ""
```